**Q: How do I tell where the numbers in an /alts-brief came from?**

Check the citations and the Sources line. The /alts-brief skill in Anthropic's Claude for Financial Advisors plugin tells Claude to cite the platform behind the alternative-investments data: iCapital, Addepar, CAIS or more than one. When the book spans several, the brief names which platform each figure came from.

Above the position table, a Sources line names each platform read with the status that read returned: `OK`, `NOT CONNECTED`, `NOTHING FOUND` or `PARTIAL`. For a read Claude finished inline, the entry says that Claude read it itself and why. A liquid-portfolio platform that the advisor didn't name as book of record is listed as "not read — [system] is the book of record".